**Minimal Python setup for a Claude Managed Agents run? What do I create first?**

The agent comes first, then a session that refers to it. Both calls are in the Python SDK's `beta` namespace, and the feature is in beta:

```python
agent = client.beta.agents.create(
    name="Task Runner",
    model="claude-opus-5-6",
    tools=[{"type": "agent_toolset_20260401"}],
)

session = client.beta.sessions.create(
    agent={"type": "agent", "id": agent.id, "version": agent.version},
    environment_id=environment.id,
)
```

The agent definition holds the name, the model and the tools, and `agent_toolset_20260401` is the built-in toolset. The session points to the agent by both `id` and `version`. It also takes an `environment_id`; this snippet assumes you already have an `environment` object.